Letting a trusted GitHub MCP server's tools run with no check, in Claude Managed Agents (beta), means declaring the server and then pointing a toolset at it by name. A server that you don't trust should not get `always_allow`. In Python:

```python
agent = client.beta.agents.create(
    name="Dev Assistant",
    model="claude-opus-5-6",
    mcp_servers=[{"type": "url", "name": "github", "url": "https://mcp.example.com/github"}],
    tools=[
        {"type": "mcp_toolset", "mcp_server_name": "github", "default_config": {"permission_policy": {"type": "always_allow"}}},
    ],
)
```

The string `github` appears as the `name` in `mcp_servers` and again in the `mcp_toolset` entry. The two must match, and the field that makes the link is `mcp_server_name`.